**A dashboard wants a key, and the chat is the wrong place for it**

Lena, a backend developer, asks Claude to set up a weather widget through a vendor's web dashboard. One field requires her API key, and her first idea is to drop it into a message.

Claude Desktop's built-in browser, where Claude fills in web forms beside the conversation, offers another route: Claude can request an API key, a PIN, or a security answer through a secure form that is designed to keep her entry out of the chat. Lena needs the latest version of Claude Desktop for this, and some sites don't support the form.

The protection has a limit that matters for dashboards. Should the vendor's site display the key or keep it on the page, Claude may be able to read it there.